**Migration note: moving a triage bot from the Messages API to Managed Agents**

An incident-triage bot built on Claude Opus 5.6 (`claude-opus-5-6`) is moving from direct Messages API calls to Managed Agents. One setting will not carry over: the `thinking` parameter.

Thinking is the feature that gives Claude scratch paper. Claude works through the problem before replying, judges how much of that work the request deserves, and keeps it apart from the answer. Triage is a good match, since debugging, analysis and agent work, which all take several steps, benefit the most.

*Before (Messages API, Python SDK).* The bot configures thinking on each request:

```python
client = anthropic.Anthropic()

response = client.messages.create(
    model="claude-opus-5-6",
    max_tokens=16000,
    thinking={"type": "adaptive"},
    messages=[{"role": "user", "content": "Why did the nightly export job fail twice?"}],
)
```

The `max_tokens` value of 16000 has to cover two things, because the thinking is counted against that limit along with the answer. The Messages API has thinking on by default. A caller can send `thinking: {"type": "disabled"}` to switch it off, but only to a model that accepts that value, and where thinking starts out off, setting `thinking` enables it.

*After (Managed Agents).* Thinking is always on. Managed Agents chooses the thinking configuration, and the agent definition contains no `thinking` field, so there is nowhere to copy `{"type": "adaptive"}` to. Any code path that disabled thinking for simple tickets has no counterpart either and should be dropped from the migration plan.

*A term for the runbook.* The bot calls tools to fetch logs. When Claude uses tools, it can think again after each tool result comes back, and that behavior is called interleaved thinking.